**WebFetch in Claude Code**

WebFetch is the built-in Claude Code tool that Claude uses to look something up on a web page. The URL may be one that you supply or one that Claude found itself, for instance in a result from the WebSearch tool. For most pages, the full text never reaches Claude. Claude poses a question about the page, and a separate model call reads the page and sends back an answer.